`Variant.paired` is a two-level map in the hillclimb/v2 `state.json`, keyed first by split and then by metric id. Each value is a `PairedDelta`, the paired per-case delta of that version against the baseline for one criterion.

```ts
paired?: { [split]: { [metric_id]: PairedDelta } }
```

The hillclimb renderer reads `.significant`, which is true when the confidence interval excludes zero, to gate heat-tinting of cells. Deltas within noise stay neutral, and the numbers remain in the field for audit.